A program manager at a media company had already drafted a spreadsheet of teams and permissions for a Claude Enterprise launch when a colleague asked whether everyone would even live in the same container. She had skipped a step. A Claude Enterprise rollout involves five decisions, and the first is Structure & Identity, which settles how many Claude organizations the company runs. An organization is the boundary around members, groups, settings, and data. Every other rollout decision sits inside that answer. With one organization, each later choice is made once; with several, the five decisions repeat per organization. Her order of work became: confirm the prerequisites, decide the organization count, then set up provisioning, which is how members actually arrive in the organization.